**Assigning procedure codes from encounter documentation**

To get CPT and HCPCS Level II procedure codes out of the documentation for a clinical encounter, Anthropic's Claude for Healthcare plugin includes a dedicated skill. A warning in the plugin README applies to it: the contents are experimental, have no validation for clinical use, and need qualified human review before they inform any patient-care or coverage decision. The skill is named `procedure-coding`, and it lives in the anthropics/healthcare repository on GitHub under `plugins/healthcare/skills/procedure-coding`.